Halfway through a week-long literature review, a materials-science lab realizes the job has grown to several hundred papers. A researcher updates the agent so that it can process them in parallel, returns to the open session, and sees no change in what the agent can do.

The lab is using Claude Managed Agents (beta), and the setting is dynamic workflows, which let an agent write a workflow and start a run over many items. A session copies this setting from the agent when the session is created. A later `agents.update()` changes the agent but not sessions that already exist.

To get runs, the researcher creates a new session after the update and makes sure the system prompt says when to start one. The reverse holds too: sending `workflows: {"type": "disabled"}` does not switch workflows off in sessions that were created while they were enabled.